**More than a correct answer**

Materials in which every task asks students only for a correct answer fall short of the K-12 rubrics that Anthropic and Learning Commons published in the k12-teacher-skills repository. A minimum of one task or prompt has to make students do something further: explain their reasoning, evaluate a strategy, or connect representations. The requirement belongs to the Rigor (R) bucket, where it carries the title critical thinking demanded.